**Comparing two harnesses for a test-suite port with Claude Fable 5**

A team wants to move several test packages to a new framework. Claude Fable 5 acts as orchestrator, the agent that hands out subtasks, and subagents do the porting. Two designs are proposed.

| | Harness A | Harness B |
|---|---|---|
| Communication | The orchestrator blocks until each subagent returns | Messages are asynchronous |
| Subagent lifetime | A new one starts for every package | Each one is long-lived and keeps its context |
| Delegation guidance | None | Explicit in the prompt |

Harness B follows the recommended pattern. Claude Fable 5 dispatches parallel subagents more readily than prior models, so frequent use paired with clear guidance on when to delegate suits it. Subagents that retain context across subtasks save time and cost through cache reads and avoid a bottleneck on the slowest one. B's prompt includes:

```text
Delegate independent subtasks to subagents and keep working while they run. Intervene if a subagent goes off track or is missing relevant context.
```

Neither proposal covers reporting, which matters on a long autonomous run. The team adds:

```text
Before reporting progress, audit each claim against a tool result from this session. Only report work you can point to evidence for; if something is not yet verified, say so explicitly. Report outcomes faithfully: if tests fail, say so with the output; if a step was skipped, say that; when something is done and verified, state it plainly without hedging.
```

Effort, the setting that balances intelligence, latency and cost, is the remaining choice. Higher effort on Claude Fable 5 often yields excellent verification behavior, sophisticated reasoning and highly rigorous output. If the porting proves routine, however, the model may collect context and deliberate past what the task needs.